**What adding `owner/*` removes from a Claude Tag Bundle**

Adding an `owner/*` entry to a Claude Tag Bundle's GitHub repositories has a side effect: if Claude's GitHub App no longer reaches a repository in that GitHub organization, the Bundle's access to that repository is removed. Apart from this case, access that does not show up when the Bundle's repositories are read survives an update untouched. The endpoint with this behavior is Update Bundle Repositories in Anthropic's beta Organization API, `POST /v1/organizations/claude_tag/bundles/{bundle_id}/repositories`.